A lawyer who never handles disputes installs a colleague's favorite plugin and begins to suspect it was built for different work. She wants to know who it serves and where to look instead.

The litigation-legal plugin, part of Anthropic's claude-for-legal GitHub repository, answers this in the preamble of its setup skill, `/cold-start-interview`. It says the plugin "is for people who work litigation — managing a portfolio of matters in-house, drafting briefs and doing discovery at a firm, or both as a solo practitioner." Those three groups match the roles its interview branches on: in-house, firm associate and solo.

For anyone outside litigation, the same preamble asks "Not your area?" and names a command to run:

```
/legal-builder-hub:related-skills-surfacer
```

The pointer appears before the quick-or-full choice is made, so she sees it before investing time in the interview.